A mobile developer at a retail company is asked to let shoppers reach a support agent by chat or video from inside the store's Android app, and she wants Claude to have guidance written for that exact job. The piece that fits is the `contact-center/android` skill, which belongs to the partner-built Zoom plugin in Anthropic's GitHub repository anthropics/knowledge-work-plugins, at `partner-built/zoom-plugin/skills/contact-center/android/SKILL.md`. Its subject is the Zoom Contact Center SDK for Android. Its description says to use it for native Android chat, video, ZVA and scheduled callback integrations, along with campaign mode, service lifecycle, and rejoin handling. Her chat and video work falls inside that scope. To get it, she installs the Zoom plugin directory as a local Claude plugin, whose manifest is `.claude-plugin/plugin.json`.